**Q: I thought `ScheduleWakeup` with `stop: true` shut down everything `/loop` had scheduled. It reported zero cancelled and my recurring job is still there. Bug?**

That is the intended behavior. In the Claude TypeScript Agent SDK, a `ScheduleWakeup` call with `stop: true` cancels pending wakeups instead of scheduling one, but it does not cancel a recurring `/loop` cron.

Two optional output fields describe the stop:

- `stopped` is true when the call used `stop: true`. It requires Claude Code v2.1.202 or later.
- `cancelledWakeups` counts the pending wakeups that the call cancelled. It requires Claude Code v2.1.206 or later.

A `cancelledWakeups` value of 0 means no wakeup was pending, which matches what you saw: there was nothing for `stop: true` to cancel, and the recurring cron was left in place.